Sofia, a freelance developer, was designing a different communication toolkit for each role in her agent system: one set for the coordinator, another for workers, a third for helpers created mid-run. The list was growing faster than the product.

The Claude Cookbook's async multi-agent orchestration recipe, built on the Anthropic Python SDK and asyncio, uses one small set for everyone. Every agent, in both the fixed N-agent team pattern and the dynamically spawned async subagent pattern, gets the same two messaging tools:

```python
BASE_TOOLS = [SEND_MESSAGE, WAIT_FOR_MESSAGE]
```

`SEND_MESSAGE` is the definition of the `send_message` tool, which delivers a message to one or more other agents. `WAIT_FOR_MESSAGE` defines `wait_for_message`, which blocks until another agent writes. The recipe's agent loop, `run_agent`, falls back to `BASE_TOOLS` when no `tools` argument is given, so Sofia's coordinator and workers can all talk through the same pair.